A market research agent lets an analyst switch off a tool while a long job runs. One request fails: Claude's turn had paused, ending in a server tool result, and the code added the switch-off directly after it.

Changing available tools between turns is done with mid-conversation tool changes, a beta feature of the Claude Messages API. A `role: "system"` message in `messages` carries `tool_addition` or `tool_removal` blocks, which avoids editing the `tools` array and invalidating the prompt cache. These blocks can't directly follow a paused `assistant` turn, meaning one that ends in a server tool result. At that position a system message may hold `text` blocks, but neither kind of tool block is accepted.

The agent should resume the paused turn first. It then sends the `tool_removal` block in the next `system` message. A text-only instruction could have gone in straight after the pause.